**I keep seeing "ZDR" next to Claude features. What's the status for the text editor tool, and is there fine print?**

ZDR stands for zero data retention, and the text editor tool (`str_replace_based_edit_tool`) is listed as eligible for it. The fine print is that restrictions apply to Covered Models, so eligibility is not unconditional; check whether the model you call is one of the Covered Models. The other relevant detail is where the tool runs. It is a client-side tool: Claude sends commands such as `view` or `str_replace` through the Messages API, and your code executes them on files in your own environment, then returns the results to Claude.